Equity in the balance sheet template of the initiating-coverage skill is made up of five rows: Common stock, Additional paid-in capital, Retained earnings, Treasury stock and Other equity. Treasury stock is shown as a negative in parentheses. Below these rows the template gives TOTAL EQUITY and then a TOTAL LIAB + EQUITY line. The skill, from the equity-research plugin in Anthropic's anthropics/financial-services GitHub repository, includes this template in Step 6 of Task 2, its Financial Modeling workflow.